**Q: What's the longest period one request to the Claude activity summaries API can cover?**

The maximum is 366 days. On Get Activity Summaries (`GET /v1/organizations/analytics/summaries`), the span from `starting_date` (inclusive) to `ending_date` (exclusive) may be at most 366 days. The endpoint returns one entry per day, so the day series in `data` holds at most 366 entries.

A full year therefore fits in one call, and a longer period has to be split into several requests with different date ranges. Separately, `starting_date` can be no earlier than 2026-01-01. This Claude API endpoint is available on the Claude Enterprise plan with an API key that has the `read:analytics` scope.